The listing for "Back to Individual Contributor (IC)", a guest lecture on Anthropic's claude.com site, opens with an observation about careers: "Engineering leadership is commonly equated with managing people, and a bigger team is often seen as progress." Against that background, it describes the path of the speaker, Ryan Law of Grab, as "a less common route". Law went from Head of Engineering at Grab back to an individual contributor (IC) role, which is a role that does not involve managing people.